Tines 3B, a Claude-powered platform on the Claude Marketplace, is described in its listing as "the complete environment for enterprise AI." The listing says that Tines 3B gives teams across an organization a secure way to build, deploy and operationalize software. It adds that those teams can put AI to work across three areas: their business systems, their data and their organizational knowledge.